A construction firm's developer is syncing job codes into Claude Enterprise. Each reporting category she fetches has both a readable name and a long identifier, and her helper function stores just the name, assuming it works everywhere.

With project tags (beta, Claude Enterprise), such a category is a tag key, and its two fields serve different Admin API tasks. The `key` field, a name such as `cost_code`, is what she sends to set or remove a project's tags. The `id` field, such as `tkey_011CApj74oBi3YEPAowfXi4W`, is what she sends to add a value to the tag key's list. In the Python SDK, adding a value passes the ID:

```python
client = anthropic.Anthropic()

tag_value = client.beta.organization.apps.project_tag_keys.values.create(
    "tkey_011CApj74oBi3YEPAowfXi4W",
    value="CC-4410",
)
```

Her helper should keep both fields from the tag key listing.